Feeding user messages to a TypeScript Agent SDK session from an `AsyncIterable<SDKUserMessage>` has one consequence to plan for: once the iterable finishes, the SDK closes the session's input. That feeding is done by `Query.streamInput()`. Shutting everything down is a separate step. For a forceful end that terminates the underlying process and releases all resources, call `Query.close()`, which returns `void` rather than a promise.

```typescript
// q is the Query object; messages is an AsyncIterable<SDKUserMessage>
await q.streamInput(messages);

// forcefully end the query and its process
q.close();
```